**Getting Remote Control back after updating Claude Code**

Someone who found Remote Control switched off after moving to Claude Code 2.1.339, released December 7, 2026, should look through their settings files for `disableRemoteControl: true` and remove it. The release altered the way Claude Code reads that setting. It also added a step to the default: the terminal began asking first, before Remote Control turns on. An admin who wants the feature on can still arrange that through MDM (device management) or `managed-settings.json`, and the setting for it is `remoteControlAtStartup`.